A research agent built on Claude Opus 4.7 might call tools many times in a row, search the web in detail and query a knowledge base. That exploratory pattern, like coding and other agentic work, has a recommended first setting for effort, the parameter that governs token spending. The setting is `xhigh`, passed in the Messages API as the value of `output_config.effort`. A team that adopts it should budget for meaningfully more tokens than the same work would consume at `high` effort on Claude Opus 4.7.